**Decision guide: which Claude Platform page answers a model, cost or speed question**

Four pages on platform.claude.com cover choosing a Claude model and controlling what it costs and how fast it responds. They overlap a little, so the wording of the question decides which to open.

*"Which models exist, and how do they compare?"* The Models Overview sets out, for all Claude models, the current model IDs, context windows, pricing and comparative latency. It lives at `https://platform.claude.com/docs/en/about-claude/models/overview.md`.

*"What is the rate per token?"* The Pricing page, `https://platform.claude.com/docs/en/about-claude/pricing.md`, publishes the current Claude API price per million tokens, for input and for output.

*"How can the bill go down?"* Cost optimization has its own page at `https://platform.claude.com/docs/en/about-claude/models/optimizing-for-cost-and-intelligence.md`. It reports measured cost levers and the savings from caching and batching. It compares cost per task across effort settings and models, describes budget controls, and gives guidance on using several models. The same page shows how to tell the model that time matters and how to show it the elapsed time.

*"How can responses arrive sooner?"* The Reduce Latency page, `https://platform.claude.com/docs/en/test-and-evaluate/strengthen-guardrails/reduce-latency.md`, lists the ways to cut latency and explains how to measure it.

Latency questions touch three of these. Comparing models with one another is a job for the Models Overview. Measuring and reducing delay is covered by Reduce Latency. Making the model aware of the clock during a task is explained on the cost optimization page.